**Design note: group-based access to Claude projects (Enterprise, beta)**

On Claude Enterprise plans, a classic project can be shared with a group rather than with each person separately. The feature is in beta.

*Prerequisite.* An admin has to turn on "Share resources with this group" in the group's visibility settings. A group that has just become visible may need a few minutes before it shows in the picker.

*Granting access.* Click "Share" to the right of the project name, type the group's name in the Add people or groups field, and pick the result that carries a group icon and the label Group. Select "Can view" or "Can edit", then click "Share".

*Lifecycle.* Membership drives access. People who join the group later are admitted automatically. People who leave lose the project unless they have access some other way, and deleting the group removes its access. Allow up to five minutes for an access change to apply.

*Scope.* A group may span child organizations, but a shared project stays scoped to the organization that it belongs to. Group members outside that organization get nothing from the share.

*Visibility is not an access control.* It determines who can find a group in the picker. Once a project is shared, every group member in the project's organization can open it, even if the group isn't visible to their organization.

*Administrative override.* Owners can turn off project sharing for the organization or, on Enterprise plans, for specific roles. Affected users see "Project sharing is turned off by your administrator" in the "Share" menu and cannot add users or groups. They can still change or remove existing access, and projects already shared remain shared.